Priya teaches an evening class on financial history at a community college. For one lesson she wants to show how a single cryptocurrency's price moved across a stretch of months, and she also wants to tell students exactly what that coin was trading at on one particular day she plans to discuss.

The CoinGecko connector for Claude handles both needs. Its listing in the Claude marketplace says it can chart a coin's price history over any date range, and it can look up what a coin traded at on a specific past day. For the first, Priya names the coin and the start and end dates she cares about, since the range is hers to choose. For the second, she names the coin and a single date. The connector's tools include get-coin-market-chart and get-coin-history.